**How to prepare Foundry direct for Claude's Office add-ins**

Foundry direct is the connection path on which the Claude add-ins for Excel, PowerPoint, Word, and Outlook call your organization's Microsoft Foundry resource directly. These steps cover what an IT admin must have in place.

1. **Meet the baseline shared by every third-party path.** Install Claude for Excel, PowerPoint, Word, or Outlook from Microsoft AppSource or through admin deployment. Confirm that you have Microsoft 365 with Entra ID, which handles admin consent and token issuance.

2. **Deploy a model.** The Foundry resource needs at least one Claude model deployed. Name each deployment with the default model ID, for example `claude-opus-4-8`. Custom names do not meet the requirement.

3. **Pick one credential path.** The add-in authenticates either with each user's Microsoft Entra ID token, which is called keyless, or with the resource API key.

4. **For keyless, configure Entra and roles.** Use your own Entra app registration, add the Azure Cognitive Services `user_impersonation` delegated permission, and grant admin consent for it. Make sure the users hold the Cognitive Services User role on the Foundry resource.

5. **For the API key, copy it from the portal.** Open Azure Portal, go to your Foundry resource, select Keys and Endpoint, and take KEY 1.

Your IT team manages all of these resources, and Anthropic cannot provide or reset the credentials. If the rollout includes Claude for Outlook, that add-in has further Microsoft Graph consent and model version requirements beyond these steps.